Anthropic's article "Zero Trust for AI agents," published May 27, 2026, includes a forecast about which organizations will be best positioned for the shift to AI-accelerated attacks. It names two traits. Their fundamentals will be strong enough that AI-assisted scanning finds fewer bugs in the first place, and their agent deployments will be architected for breach from day one.